**What stops the daily report in claude-for-manufacturing from stating an unverified cause as fact?**

The downtime record has a required enum, `diagnosis_state`, whose values are `advisory`, `technician_confirmed` and `superseded`. Its purpose, in the words of the downtime record contract, is that it "keeps advice labelled as advice." Chain 4, which runs from the `breakdown-diagnosis` skill to `daily-production-report`, pauses at a human working a physical machine, and the diagnosis is advisory throughout. A report that presents an unconfirmed leading cause as the reason for the stoppage is asserting something that no one verified. In the contract's worked example, where the technician has not finished, the record carries `diagnosis_state: advisory`, and the report must give the leading cause with its confidence and that state, not as the established reason.